**Finding the full API list for Zoom's React Native Meeting SDK wrapper**

Someone who looks for the complete API listing of Zoom's React Native Meeting SDK wrapper meets two different page names. Following the package README leads to `react-native/annotated.html`, but the typed reference currently starts at `modules.html`. The Zoom plugin for Claude, a partner-built plugin in the anthropics/knowledge-work-plugins GitHub repository, records this mismatch in its "Deprecated and Contradictions Notes" and reads it as inconsistent documentation routing from one version to another.